**I've seen a long and a short version of the `bundle_attachment_not_supported` message from the Claude Tag API. Are both real?**

Yes, this `400` Bundle error has two messages. The long one gives examples of attachments that the API doesn't support editing:

```text
bundle_id: the bundle has an attachment this API doesn't support editing, such as the organization, an environment, a member's account, a project, a member's one-to-one chat with Claude or an Enterprise Grid as a whole; it is edited in claude.ai
```

The short one names plugins or credentials, with braces marking the part that varies:

```text
bundle_id: the bundle has an attachment this API doesn't support editing; its {plugins or credentials} are edited in claude.ai
```

You can still delete the Bundle's credentials with the API, and other changes happen in claude.ai. The Claude Tag API is a beta for Claude Enterprise organizations only.